**The Twilio plugin for Claude Code**

Twilio's entry on the Claude plugin marketplace, found at claude.com/marketplace/plugins/twilio-developer-kit, is a plugin that lets developers build on Twilio from Claude Code. It has two components: Twilio's skills and the Twilio docs MCP server, a server that uses the Model Context Protocol (MCP).

The skills are the part that the listing explains in the most detail. Twilio Skills are described there as "procedural knowledge for AI coding agents." The listing breaks that phrase into three questions that the skills answer for an agent: which APIs to use, in what order to use them, and what to avoid. The first question is about selection, the second about sequence, and the third about pitfalls.

The listing also states how far the skills reach. They cover SMS, Voice, WhatsApp, Verify, SendGrid, Compliance, and 30+ products.

Several of those names correspond to tasks that the marketplace page says the plugin supports. On the messaging side, a developer can send SMS, WhatsApp, RCS and Twilio Email. On the voice side, the plugin is presented as a way to make calls, receive calls and build voice AI agents. SMS and WhatsApp therefore appear twice in Twilio's description, once as channels that the plugin can send on and once as subjects that the skills cover, while Voice in the skills list sits alongside the calling and voice agent tasks.